**We were going to flip everyone from Claude Enterprise to Claude Desktop on our cloud provider over one weekend and shut off claude.ai. Bad idea?**

Anthropic recommends waves instead: move one set of users at a time, with an overlap period when Claude Enterprise and Claude Desktop on 3P (the third-party provider deployment) both run. Pick a clear cutoff date and give every user a short checklist to finish before moving. Leave claude.ai available until the last wave has imported, since sign-in import depends on it.

The work falls into five phases:

1. Plan for migration.
2. Set up the new environment.
3. Prepare existing users.
4. Run a pilot, then move in waves.
5. Wind down Claude Enterprise.